The browser profile is one of two things to prepare before running a driver for the beta browser toolset (Anthropic Python or TypeScript SDK) against anything but a throwaway browser; a URL policy is the other. The driver operates the browser for Claude. Give it a profile that isn't signed in to any account whose data or actions you wouldn't hand to Claude.